**Waiting for a Claude batch to finish in Python**

A job sent to the Claude Batch API runs asynchronously, so a Python program that needs the answers waits by polling: it checks the job's status, sleeps, and checks again until the status reads `"ended"`. The example below pauses ten seconds between checks. With the Anthropic Python SDK, each check passes the batch's ID to `client.messages.batches.retrieve` and reads `processing_status` from the response.

```python
import time
import anthropic

client = anthropic.Anthropic()

def wait_for_batch(batch_id):
    while client.messages.batches.retrieve(batch_id).processing_status != "ended":
        time.sleep(10)
```